**Breaking the interest loop in an LBO model**

A circular reference, where a calculation ends up depending on its own result, can arise in a leveraged buyout model's interest line. Interest affects cash flow, cash flow determines paydown, and paydown sets the ending balance, so interest based on that ending balance loops back on itself. Using the Beginning Balance breaks the loop, and it is chosen over both the average and the ending figure. Anthropic's lbo-model skill, in the model-builder plugin of its financial-services repository on GitHub, prescribes this approach.